**Q: My Hardware Buddy device misses some of Claude's longer replies. I've heard big turn events get dropped and that the cutoff counts bytes, not characters. Is that so?**

Yes on both counts. In the Hardware Buddy BLE Protocol, the Claude desktop apps fire a one-shot event for each completed turn. It contains the raw SDK content array: text blocks, tool calls, and any other content from the message.

```json
{
  "evt": "turn",
  "role": "assistant",
  "content": [{ "type": "text", "text": "..." }]
}
```

Any event that serializes larger than 4KB is dropped, and that size is measured in UTF-8 bytes rather than character count.